**`thinking.type.enabled` and the error text it produces**

`thinking.type.enabled` is how the Claude Messages API refers to the legacy extended thinking setting `thinking={"type": "enabled", ...}`. Sending that setting to Claude Sonnet 5.5 (`claude-sonnet-5-5`) returns a 400 error, and the message names both the unsupported value and the two settings that replace it, adaptive thinking and effort:

```
"thinking.type.enabled" is not supported for this model. Use "thinking.type.adaptive" and "output_config.effort" to control thinking behavior.
```